**Erasing old text while keeping proof of the change**

Compliance workflows can pull in two directions: certain content has to disappear, yet the record of who acted and at what time has to stay. Claude Managed Agents memory stores (beta) keep an immutable version for every mutation of a memory, and one operation meets both demands for a past version by clearing its content and leaving the audit trail in place. That operation is redact. It works on historical versions only, so the current head of a live memory is not an eligible target.